A team that wants to share one set of files and instructions in Claude should watch for one switch while creating the project that holds them. When Project coordinator appears during creation, it has to be off for the project to be shareable. The full sequence runs: open Projects, choose New project, enter a name, check that switch if it is shown, and click Create project. Files and instructions are added after that.